**Does Claude's thinking get its own separate token allowance, outside the normal limits and billing?**

It doesn't. On the Claude API, thinking tokens (the tokens Claude generates in thinking blocks) are accounted for in four ways. They count toward the context window, they are a subset of your `max_tokens` parameter, they are billed as output tokens, and they count toward rate limits.

Because thinking falls within `max_tokens`, size that value with both the thinking and the text response in mind. Also expect variation if you use adaptive thinking. In that mode Claude determines its thinking allocation dynamically, so thinking token usage differs from one request to the next and you can't assume a fixed amount per call.